**Hosting a Claude Corps Fellow: What a Nonprofit Receives and What It Is Asked to Do**

In Claude Corps, Anthropic's fellowship program that embeds AI-trained fellows in nonprofits, the nonprofit that takes in a fellow is called a host organization. Hosting comes with a set of resources and a set of commitments, which the table lists side by side. The rows do not pair one item with another.

| A host organization receives | A host organization is asked to |
|---|---|
| Fully funded fellows | Name a fellow supervisor |
| A $10,000 implementation grant | Provide systems access |
| Claude licenses and API credits | Join the host community of practice |
| Dedicated Anthropic office hours | Develop a plan for sustaining the work beyond the fellowship year |
| Two in-person convenings | |

The left column mixes several kinds of support. Fellows are the people, the $10,000 grant is money for implementation, the licenses and API credits give access to Claude, and the office hours and convenings provide time with others.

The right column holds what Anthropic lists as part of being a great host. One of the four items looks past the placement itself, since the host is asked to plan how the work will continue after the fellowship year is over.

Two responsibilities sit outside the host's column. The program is funded and managed by Anthropic in partnership with CodePath, and the fellows' employer of record, the organization that formally employs them, is CodePath. The fellow's supervisor, however, is named by the host.